The Verification Portal is where you accept the **Platform Zero Data Retention terms**. Accepting them is the step for offering zero data retention (ZDR) to your end customers on either of two platforms: Claude Platform on AWS and Claude Models on Google Cloud (Anthropic managed). The step is the same on both, though the way you open the portal depends on which platform you use.